On a build server, a PHP changelog generator gets its Claude API token through Workload Identity Federation. A developer tries two shortcuts in the extra headers: putting a different token in `Authorization`, and turning on a beta feature with an `anthropic-beta` header.

The general rule in the Anthropic PHP SDK is that a value in `extraHeaders` replaces the matching header, even one that the SDK sets by default:

```php
requestOptions: RequestOptions::with(extraHeaders: ['my-header' => 'value']),
```

Some headers fall outside that rule. When the client's token comes from Workload Identity Federation or from a CLI sign-in, the SDK sets `Authorization` itself. For the beta feature, the developer should call a beta method and pass its `betas` parameter instead of writing an `anthropic-beta` header.